The Files API on Claude Platform handles files in both directions. You upload a file once and then refer to it by its `file_id` in later requests. You can also download files that skills or the code execution tool create, where skills are reusable packages of instructions, metadata and optional scripts that Claude uses.